**How to send sub-agent extracts to Claude Opus 5.5 with the Anthropic Python SDK**

These steps follow Step 6 of the Claude Cookbook recipe "Using Haiku as a sub-agent" (published March 13, 2024). They assume two variables already exist: `QUESTION`, the user's question about Apple's earnings, and `extracted_info`, the combined text that Claude Haiku 5.5 sub-agents (smaller extraction calls) produced from the earnings PDFs.

1. **Build the message list.** It holds one message with the role `user`, and that message's content is a list with a single block of type `text`. Three things go into the text: the question, a request for matplotlib code, and the combined extracts placed after the heading "Extracted Information:".
2. **Call the model.** Pass `model="claude-opus-5-5"`, `max_tokens=4096` and the messages to `client.messages.create`.
3. **Read the reply.** Go through `response.content`, keep the blocks whose `type` is `"text"`, and join their `text` values into one string.

```python
from anthropic import Anthropic

client = Anthropic()

messages = [
    {
        "role": "user",
        "content": [
            {
                "type": "text",
                "text": f"Based on the following extracted information from Apple's earnings releases, please provide a response to the question: {QUESTION}\n\nAlso, please generate Python code using the matplotlib library to accompany your response. Enclose the code within <code> tags.\n\nExtracted Information:\n{extracted_info}",
            }
        ],
    }
]

response = client.messages.create(model="claude-opus-5-5", max_tokens=4096, messages=messages)
generated_response = "".join(block.text for block in response.content if block.type == "text")
print(generated_response)
```

The request carries no PDFs or page images, since the extracts reach Claude Opus 5.5 as text inside the one content block. If you go on to run the matplotlib code in the reply, use a sandboxed environment in production.